**"Change anything" rarely means anything**

Suppose a team tells Claude to edit whatever raises the eval score of their Claude app. That answer is acceptable, yet most apps still contain something that has to survive untouched: a required tone, a tool the team is contractually bound to keep, or a compliance disclaimer. Those parts need to be stated explicitly, and once stated they stay unedited regardless of how promising a change to them appears. For this reason `/claude-api hillclimb`, which iterates on an app against a fixed eval, always asks for an off-limits list and treats it as a hard constraint.